**`efs_edc_20261119`: one policy name, two calls**

`efs_edc_20261119` is the Enterprise Frontier Safeguards (EFS) policy name that a platform on Amazon Bedrock uses twice while onboarding an end customer. In the Anthropic Python SDK it is first the `policy` argument, with `limit=1`, of the beta call that returns the newest eligibility list. It is then the key inside `policy_attestations` when the user profile is created, where the list's `elst_` ID goes in `eligibility_list_id`.

```python
import anthropic

client = anthropic.Anthropic()

page = client.beta.user_profiles.eligibility_lists.list(
    policy="efs_edc_20261119",
    limit=1,
)

profile = client.beta.user_profiles.create(
    name="Example Co",
    policy_attestations={
        "efs_edc_20261119": {
            "type": "list",
            "eligibility_list_id": "elst_011CZkZEw1jJdr7oATSiWoB2",
        },
    },
    betas=["platform-efs-attestation-2026-11-05"],
)
```

Between the calls, the platform checks that the customer is on the list.